Proposals to improve the core primitives of the Model Context Protocol (MCP) are coordinated by one dedicated community group. Someone reading the MCP roadmap finds that group listed in the Improved Primitives priority area. Its type is Working Group, and its name is the Core Primitives Working Group, often shortened to `core-primitives-wg` in its repository and Discord channel names.